**Worked example: changing a REST-to-GraphQL integration with Apollo GraphOS Tools**

Suppose a developer asks an AI coding agent to modify an existing REST-to-GraphQL integration and to explain a related page of Apollo's documentation in detail. Apollo GraphOS Tools is made to put that material in the agent's reach. It is a hosted MCP server, meaning a server that supplies tools to MCP-compatible clients, and the Claude marketplace lists it as the "GraphOS MCP Tools" plugin. Through it, coding agents get direct access to the Apollo Connectors specification and to Apollo's official documentation.

1. **Connect the client.** According to the Claude marketplace listing, there is no authentication step and no setup. The developer points an MCP-compatible client at the endpoint and begins building. The listing says that any MCP-compatible client will do.

2. **Consult the specification.** For the integration work, the agent can use Connectors Spec, whose identifier is `ApolloConnectorsSpec`. This tool provides the official Apollo Connectors specification, and its stated use is creating and modifying REST-to-GraphQL integrations. The developer's request is a case of modifying one.

3. **Read the documentation page.** For the explanation, the agent can use Docs Read, whose identifier is `ApolloDocsRead`. The tool returns the page's full content in Markdown, and it can do this for any Apollo documentation page. The listing says the purpose is to let agents give guidance that is complete and detailed.

In this example the agent draws on both kinds of material that the server offers, with the specification coming from `ApolloConnectorsSpec` and the documentation coming from `ApolloDocsRead`.